A bicycle parts wholesaler runs a catalog agent on Amazon Bedrock, and Tomasz, who maintains it, has given it two custom tools: one looks up supplier pages and one returns old order notes full of dead links. He wants only the supplier tool's links to be fetchable. In the Anthropic Terraform provider's `anthropic_beta_bedrock_agent` resource, `web_fetch.url_sources.client_tool_results` decides which custom tools' results contribute URLs that the `web_fetch` tool may fetch. It takes "all", which is the default, "none", or an `only` or `except` list. Every name in such a list has to be a custom tool in the same `tools` array of the agent. Under `tools.agent_toolset_20260401.configs.web_fetch`, Tomasz names his supplier tool:

```terraform
url_sources = {
  client_tool_results = {
    only = { tools = [{ name = "supplier_lookup" }] }
  }
}
```

The order-notes tool is absent from the list, so its links are no longer fetchable.